Checking a requirement against the known exclusions is only a first step when planning a Swift app that uses Claude via Apple's Foundation Models framework. Beta headers, token counting, the Files API, batch processing, stop sequences and controls over prompt caching are all ruled out by name, although caching itself happens automatically. Other features can be missing too, since the underlying rule excludes whatever Apple's provider protocol cannot represent. That rule governs Claude for Foundation Models, a package still in beta.